`parse()`, `stream()` and `tool_runner()`, the helpers in the `anthropic` Python SDK 1.x, take `output_format` in exactly one form: a type, such as a Pydantic model or class. The non-beta `messages.count_tokens()` accepts a type too. Upgrading from 0.x leaves these Claude API calls untouched. The value shows which rule applies, since a class name stays while a dict literal moves to `output_config={"format": {...}}`.

```python
# Order is a Pydantic model; no change needed on 1.x
client.beta.messages.parse(..., output_format=Order)
```